**Decision Guide: Which Trellis Tool Matches a Question About People or Firms**

"Trellis - Claude for Trial Court Litigators" is a plugin that appears in the Claude marketplace on claude.com and is meant for lawyers who work in trial courts. Its listing says that it enables legal research, judge and opposing counsel analytics, expert witness vetting, and motion drafting grounded in real precedent. Two of those uses, the analytics and the vetting, are about people and firms. This guide matches such questions to tools by what the tool names say.

**If the question is about a judge:** Three tools name judges. The Search group has `Search-search_judges` and `Search-get_judge_profile`, and the Analytics group has `Analytics-get_judge_analytics`.

**If the question is about opposing counsel:** An individual lawyer is the subject of `Search-search_attorneys`. A firm is the subject of `Analytics-get_lawfirm_analytics`. Verdict statistics for a particular lawyer fall under `Analytics-get_verdict_stats_by_attorney`.

**If the question is about an expert witness:** The tool that names experts is `Search-search_experts`. None of the Analytics tool names mentions experts.

**If the question is about a party to a case:** The matching tool is `Search-search_parties`.

**If the question is about verdict figures in general:** `Analytics-get_verdict_stats` covers verdict statistics overall, in contrast to the version that is organized by attorney.

Two further tools in the Search group name categories instead of people: `Search-get_specialties` and `Search-get_matter_types`.